Before writing a Claude API call in C#, check whether the feature is beta, because that decides the client path and the types. Tool search, web search, the memory tool, programmatic tool calling and Agent Skills are non-beta. So are user profiles, cache diagnostics, vision, citations, search results, mid-conversation system messages, and request and response headers. All of those use non-beta types with `client.Messages.*` in the Anthropic C# SDK. Task budgets, context editing and the advisor tool are beta: their types come from the `Anthropic.Models.Beta.Messages` namespace, and their requests are sent with `client.Beta.Messages.*`.